Kwame's feature-flag service remembers the first token each Claude Code session sends and raises an alarm if a different one appears. During an all-day refactoring job, the alarm fires even though nothing was stolen.

Changing tokens are normal in a Claude Code self-hosted environment (public beta on Team and Enterprise plans). Anthropic issues the session token, the JWT in `CLAUDE_CODE_SESSION_ACCESS_TOKEN`, with a four-hour lifetime by default and a maximum of eight hours. Before it expires, the runner refreshes the token and pushes the new value to the session. Subprocesses that Claude starts after a refresh inherit the new value. A single session can therefore present several distinct valid tokens over its lifetime.

Kwame should drop the comparison with the first token and verify each incoming one on its own. That includes the expiry check: his service rejects any token whose `exp` claim is in the past.